**I'm a new admin for our Claude Enterprise account, and my manager wants costs per department. Can I get that without rebuilding our team structure by hand?**

Yes, provided your departments exist as SCIM groups, the user groups your IT team already manages. The Claude Enterprise admin analytics dashboard, as Anthropic described it on July 2, 2026, shows usage and cost by group and by user. Filtering by those SCIM groups makes the breakdown follow your existing org chart. The dashboard also places output directly next to its cost, including artifacts created, files edited, and skills and connectors used. Your manager can therefore see what a group produced with Claude beside what that group spent.